For market mapping, pitch preparation or competitive intelligence, a user may want an overview of recent M&A and deals, either across a sector or for one company. A prompt like the README's example, "Summarize recent transactions in the data infrastructure space", requests that overview from S&P Capital IQ transaction data. The skill that handles it is Industry Transaction Summaries in the S&P Global Plugin, and it needs a subscription to the S&P Global LLM-ready API.